**`500`, `503`, and lost responses in the Plugins API**

`503` from the Claude Enterprise Plugins API is usually a temporary failure, and `500` is an internal error. After either, or after a lost response, what you can repeat depends on the request. Reading, validating, changing the served version, and setting an installation setting or a marketplace default are safe to repeat. An upload might have been stored, so do not resend it blindly. On a `503`, retry a safe-to-repeat request with backoff, up to a limit of your own.